Leaving the final action to the owner is one of the controls Anthropic describes for its small business product. In some workflows Claude prepares the work but does not carry out the last step. Payroll is the case Anthropic gives: the run is staged by Claude and then submitted by the owner. The payroll tool in that example is Gusto, one of the integrations in Claude for Small Business.